A ski resort's lift-status assistant went live in December, and the developer assumes that the tunnel's certificate will last until the following winter. A teammate inspecting it finds an expiry date in March.

That date reflects the default in MCP tunnels on Claude Platform (research preview). The server certificate, which the tunnel proxy presents, is valid for `2160h`, or 90 days, whether `setup init` or `setup renew-cert` issued it. The certificate authority (CA) that the setup component generates is separate and lasts 5 years.

Both subcommands accept `--cert-duration` to choose another validity period. To cover the rest of the season with one 150-day certificate under Docker Compose:

```bash
docker compose run --rm setup renew-cert --output dir:/path --cert-duration=3600h
```

A run without the flag issues a 90-day certificate again. The alternative is to keep the default and renew on a schedule with `--renew-before=720h`.